Only one person at a cinema chain may run the IT team's chat command that lists Claude Enterprise security controls, because its developer fears that repeated use could cancel recorded sign-offs or pile up saved reports.

The command calls the Compliance API Security posture endpoint, and that call ends no attestation (the sign-off recorded on a control) and stores no result:

```bash
curl --fail-with-body -sS \
  "https://api.anthropic.com/v1/compliance/organizations/91012d09-e48b-438e-a489-1bebfd8fa6f9/security_posture" \
  -H "x-api-key: $ANTHROPIC_COMPLIANCE_ACCESS_KEY" \
  -H "anthropic-version: 2026-10-21"
```

The call does leave a trace. With a key for the parent organization, or a key for a single organization on Claude Enterprise, a request records one `compliance_api_accessed` activity when it passes the key, scope, and version checks and has no query parameter. Opening the command to the whole team leaves attestations untouched and adds one such activity per qualifying request. Heavier use can also return 429, since the endpoint has its own lower rate limit.